Questions about technicians, about timesheets and hours, or about field work reports (service reports are named as well) are among the cues for one skill in the Claude marketplace's Techpool plugin. According to the skill's own description, such requests call for working in the company's Techpool account, which holds its field service operations, by way of the Techpool MCP server. That skill is named `techpool`.